The Compliance API is Anthropic's API for audit and compliance data, and it uses its own key types. It has a separate setup from the two product analytics APIs. Those are the Claude Code Analytics API, called with a Console Admin API key for Claude Code productivity metrics, and the Claude Enterprise Analytics API, called with an Analytics API key for engagement, adoption, and cost data.